**Q: I prefer building tools from source. Which Go version and module path does Anthropic's `ant` CLI need?**

You need Go 1.26.11 or later. The `ant` CLI, used for signing in to the Claude API and for running Claude Managed Agents (beta) CLI examples, installs from source with this command. Note the `/v2` in the path:

```bash
go install github.com/anthropics/anthropic-cli/v2/cmd/ant@latest
```

Go writes the binary to `$(go env GOPATH)/bin`. That directory has to be on your `PATH` for the `ant` command to be found, so add it if it isn't there already:

```bash
export PATH="$PATH:$(go env GOPATH)/bin"
```

After that, `ant auth login` starts the browser sign-in.